A travel-planning chatbot uses prompt caching, yet some turns miss the cache for no obvious reason. The developer has been dumping consecutive requests to files and comparing them by eye to find what changed.

Cache diagnostics, launched in beta on May 13, 2026, has the Claude API do that comparison. On a Messages request, include the `cache-diagnosis-2026-04-07` beta header and pass `diagnostics.previous_message_id`, which identifies the previous message to compare against. The relevant part of the request body looks like this, with a placeholder value:

```json
{
  "diagnostics": {
    "previous_message_id": "<previous message ID>"
  }
}
```

The API then reports a `cache_miss_reason`, which explains where the prompt cache prefix diverged from the previous turn. With that location known, the developer can inspect the code that builds that part of the chatbot's prompt.